Microsoft Foundry shares a request size limit with the two other Anthropic-operated cloud platforms for Claude, which are Claude Platform on AWS and Claude Models on Google Cloud (Anthropic managed). All three support Messages requests and Token Counting requests of up to 32 MB. The first-party Claude API allows 128 MB on those same two endpoints, four times as much. Current values are in each platform's documentation.